Which workflow fits depends on whether a Claude-powered app can already be measured. With no eval in place, the work to do is eval-building. With a finished eval and a number that the developer wants to shift, such as a quality score that should go up, the need has changed from measuring to improving. The workflow for that second situation is hill-climbing on an eval, reached with the `/claude-api hillclimb` command, and it iterates on the app while the eval stays fixed.